Premium and Standard are the two seat types on legacy seat-based Claude Enterprise plans. A Premium seat includes access to Claude Code, and a Standard seat does not. Administrators on these plans therefore assign Premium seats to the users who need Claude Code. Usage-based Claude Enterprise plans have a different set of seat types.